**Q: My TRES recon dashboard shows a gap of a huge number of tokens near the bottom. I thought the biggest token discrepancies were sorted first. Is it broken?**

It is working as specified. The `tres-recon-gaps` skill in the TRES Finance plugin for Claude Code always orders by fiat gap, not token gap, so a very large token gap with a tiny fiat value is still shown but lands near the bottom. By default, rows are grouped by `asset.symbol`, with the net fiat gap in each group header. Groups are sorted by absolute net fiat gap, descending, and rows inside a group by absolute fiat gap, descending. On request, the skill groups by wallet (`belongsTo.identifier`) instead and applies the same sorting.